Download artifact content, the Compliance API's artifact content endpoint for Claude Enterprise, returns one version of an artifact, which is a versioned document such as code or Markdown that the assistant produced in a chat. Pass the `version_id` from an assistant message's `artifacts` array, not the stable `id`, since each new version gets its own `version_id`. The response is a JSON object: `content` holds exactly that version's text, and `title` and `artifact_type` describe the artifact.